While testing a ticketing tool, Oleg types a request that gives only a day and a month. His logs show identical calls arriving one after another, each with the wrong year, and he suspects a bug peculiar to his setup.

Model Context Protocol (MCP) proposal SEP-1303 reported the same pattern when it was created on 2025-08-05. It cited Cursor, which typically sent dates in 2024 when the user gave only a day and month or a relative date, and repeated the same `tools/call` request 3 times without learning why the call failed. The rejection was a Protocol Error, a JSON-RPC error that the MCP client catches and the model never sees.

Oleg's server should answer with a Tool Execution Error, a tool result with `isError: true` whose text states the current date. SEP-1303 is Final and historical, and the current specification is authoritative.